**I remember clicking an ancient background session in Claude Code and watching it start a weeks-old task all over again. Does that still happen? I've been avoiding old rows ever since.**

That was the behavior before v2.1.248. On those versions, if a background session's saved conversation had already been removed by transcript cleanup, opening its row re-ran the session's original prompt, which could pull a weeks-old task back into the foreground.

From v2.1.248, Claude Code refuses in that situation and tells you "This session's saved conversation is no longer on disk". The original prompt runs again if you ask for it with `claude respawn <id>`, which starts a fresh conversation. To clear the row instead, use `claude rm <id>`.